**Q: What did cache breaks cost on Claude Haiku 5.5 with a 100K-plus conversation?**

Anthropic measured this in October 2026 on the Claude Messages API with a cached conversation of about 101,000 tokens and the 5-minute prompt cache. Because each request exceeded 100,000 prompt tokens, Claude Haiku 5.5 was billed at its long context prices. The prompt side of one request came to $0.063 for a system prompt edit, which rewrote the whole conversation to the cache; $0.052 for a top-level effort change, which rewrote 81,000 tokens; and $0.005 for a request that read everything from the cache. Since these figures reflect long context prices, they describe Claude Haiku 5.5 requests above the 100,000-token mark.